The clinical-trial-protocol-skill, in the GitHub repository anthropics/life-sciences, generates clinical trial protocols for medical devices or drugs through a series of steps. Each step is carried out by a subskill, a markdown file of instructions. When a step fails or returns an error, the skill instructs Claude to display the subskill's error message and ask the user "Retry step? (Yes/No)". Answering Yes re-runs the step. Answering No saves the current state and exits the orchestrator, the top-level workflow that runs the steps.